A three-program mean of 0.34 came from uneven ipSAE interface-confidence values: 0.02 on fast ESMFold2, 0.66 on full ESMFold2 and 0.33 on Protenix. That was the result for DBL1_03, a de novo PD-L1 binder, in the Binder Gauntlet back-test. Other known binders did much better on the same mean. DBL2_02 got 0.81; single-chain avelumab Fv (variable region) got 0.83 heavy–linker–light and 0.82 light–linker–heavy; and BMS-936559 Fv got 0.64 and 0.68 respectively.